# Ask a platform engineer: is the 1-hour Claude prompt cache worth paying for?

*"We run a tutoring app on the Claude Messages API with prompt caching. One system prompt goes out dozens of times a minute, students wander off mid-chat, and a background grading agent takes about twelve minutes per run. Should everything use `"ttl": "1h"`?"*

No. Take the three parts separately. A cache entry's TTL is its lifetime: 5 minutes by default, or 1 hour at additional cost.

Your shared system prompt should stay on the default. Anything sent regularly at intervals shorter than 5 minutes keeps its 5-minute entry refreshed at no additional charge. Speed gives you no reason to switch either, because the two durations behave alike on latency. What you generally gain from caching, with either TTL, is a better time-to-first-token on long documents.

The stored student conversations are a different matter. When a chat is long and the person may not answer within the next 5 minutes, the 1-hour cache fits. So does the grader, an agentic side-agent that runs past 5 minutes. Both fall in the band the longer lifetime is meant for: reuse that is rarer than every 5 minutes but more frequent than hourly.

Two other motives justify it. One is a follow-up where latency matters and which may arrive after the 5-minute mark. The other is rate limit utilization, since cache hits are not deducted against your rate limit.

The longer lifetime is requested like this:

```json
"cache_control": {
  "type": "ephemeral",
  "ttl": "1h"
}
```

If a single request ends up carrying both lifetimes, watch the order. Longer TTLs come first, so a 1-hour entry has to sit ahead of any 5-minute entries in the prompt.